Before asking Claude to summarize a conversation with `"compaction": {"type": "summarize"}`, an application needs a model that supports on-demand compaction. Support can be checked in code: send a request to the Claude API's Models API, and include the same beta header that the feature itself uses, `compact-2026-09-04`. The answer is found on the model under `capabilities.compaction`, which C# and Go developers access as `Capabilities.Compaction`.